**Q: I saw a Celigo plugin in the Claude marketplace. What is it for, and how much of the platform does it cover?**

The Celigo plugin is for building integrations on the Celigo platform with AI. According to its Claude marketplace listing, it has 30 skills. They cover flows, syncs, connections, exports/imports, mappings, scripts, settings forms, B2B/EDI, AI agents, APIs, topics, file storage, integrations, templates, access control, and troubleshooting. Among the skills are `building-flows`, for pipelines that move data from source systems to destination systems, and `building-syncs`, for managed pipelines that replicate many tables from a source application into a data warehouse.